**Reference card: Go SDK symbols for a Claude code execution response**

Code execution is a server-executed tool on the Claude Messages API: Claude's code runs on the server, and the response describes what happened. This card maps each question a Go program asks about that response to the Anthropic Go SDK symbol that answers it. It assumes the non-beta `CodeExecutionTool20260521Param` on `client.Messages.New`.

| Question | Symbol |
|---|---|
| What kind of block is this? | `block.AsAny().(type)`, inside a loop over `response.Content` |
| Which server tool was called? | `b.Name` on `anthropic.ServerToolUseBlock` |
| With what input? | `b.JSON.Input.Raw()`, the raw JSON |
| Where is the output? | `anthropic.BashCodeExecutionToolResultBlock` or `anthropic.CodeExecutionToolResultBlock` |
| How is a generated file fetched? | `client.Files.Download(ctx, id, anthropic.FileDownloadParams{})` |
| Which container ran the work? | `response.Container.ID`, which is `""` if there was none |

A complete switch has a case for all three block types. The second result type can appear when another tool lists code execution in its `AllowedCallers`, which `web_search_20260209` and later do by default. In both result types, `b.Content.Type` decides which fields are meaningful.

The download call yields an `*http.Response`, so the bytes are in `file.Body`. The program copies them to a destination and closes the body afterward:

```go
file, err := client.Files.Download(ctx, id, anthropic.FileDownloadParams{})
if err != nil {
    log.Fatal(err)
}
out, err := os.Create(id)
if err != nil {
    log.Fatal(err)
}
if _, err := io.Copy(out, file.Body); err != nil {
    log.Fatal(err)
}
file.Body.Close()
if err := out.Close(); err != nil {
    log.Fatal(err)
}
```

The `id` variable is a `FileID` taken from an entry of a result block's `b.Content.Content`.